**Getting counter data from Office agents without a metrics stream**

A team that runs its own OpenTelemetry collector for Office agents receives traces but no metrics. The counter signals are still available, because each counter increment is also written to whichever span is active at that moment, as a span event named after the counter. Those events stand in for the `office_agent.*` counters, which as metrics go only to Anthropic. Custom collectors can be set up on Claude Enterprise and on Bedrock, Vertex AI or gateway deployments.